**Q: I maintain an app pinned to an early 0.1.x build of the Claude Agent SDK for TypeScript. Which versions brought the list of available skills, plugins, and the budget flag?**

They came in three separate releases:

- Version 0.1.25 added a `skills` field to `SDKSystemMessage`, containing the list of available skills.
- Version 0.1.27 added a `plugins` field to `Options`.
- Version 0.1.30 added the `--max-budget-usd` flag.

The three additions live in different places. You read `skills` from a system message, you set `plugins` in the options object, and `--max-budget-usd` is a flag. To have all three in the Claude Agent SDK for TypeScript, move your pin to 0.1.30 or later.